Tomás stores Claude's summaries directly in a database column and wants only the summary there, without any surrounding text or markup. The Claude Cookbook guide "Summarization with Claude" (August 7, 2024) does this in Python with tags and a stop sequence. The prompt ends by asking Claude to wrap the entire summary in `<summary></summary>` tags. Passing `stop_sequences=["</summary>"]` to `client.messages.create` trims the closing tag. The opening tag, and anything before it, is removed afterwards with a split. Here `get_text` is the guide's helper that returns the text of the reply, and `prompt` is the summarization request:

```python
response = client.messages.create(
    model="claude-sonnet-5-5",
    max_tokens=8192,
    messages=[{"role": "user", "content": prompt}],
    stop_sequences=["</summary>"],
)
summary = get_text(response).split("<summary>", 1)[-1].strip()
```

The `[-1]` index keeps the text after the first `<summary>` tag, and `strip()` removes whitespace at both ends.